A tax-season chatbot ran from January through April 2026, and its developer wants total Claude cost for the season in one call. Dropping the end date seems like a way to get everything.

It isn't. A request to the beta Usage and Cost Analytics API (`GET /v1/organizations/analytics/cost` or `/usage`) can span at most 31 days. When `ending_at` is omitted, it defaults to 31 days after `starting_at` or the current time, whichever is earlier. A request starting `2026-01-01T00:00:00Z` with no end therefore stops at `2026-02-01T00:00:00Z`.

Send one request per calendar month and add the totals. Because `ending_at` is exclusive, each month's end can serve as the next month's start. One exception applies: grouping by claude.ai project or project tag has its own limits on the range, the time bucket, and `ending_at`.